**The `commands/` directory of a Claude Code plugin**

`commands/` holds a Claude Code plugin's commands, each a Markdown file with YAML frontmatter. The frontmatter has `name` and `description`, and the implementation instructions follow it. All `.md` files in the directory load automatically and integrate as native slash commands in Claude Code. In the example from Anthropic's `plugin-structure` skill, `review.md` provides the `/review` command.

```markdown
---
name: command-name
description: Command description
---

Command implementation instructions...
```